While reading a colleague's request logs, a site reliability engineer named Ines spots long addresses on the host `claude.googleapis.com`. Nobody typed such an address into the Python code, and she wants to know where it comes from.

The host identifies Claude Models on Google Cloud (Anthropic managed), the service where Anthropic operates the Claude API and Google Cloud handles access. Its Python SDK client, `AnthropicGoogleCloud`, assembles the base URL from the project, the location and the workspace ID, in this shape:

```
https://claude.googleapis.com/v1/projects/{project}/locations/global/workspaces/{workspace}/invoke
```

The `{project}` segment holds the Google Cloud project, the location segment reads `global`, and `{workspace}` holds the workspace ID, which starts with `wrkspc_`. Reading those segments tells Ines which project and workspace a request addressed. This project-scoped address replaces `https://api.anthropic.com`, the base URL of the Claude API.